Late on a Friday, Sofia repairs a broken sign-in button on her company's customer portal. Pleased with the result, she considers logging the repair in the notes her project keeps for Claude.

The update guidelines of the claude-md-improver skill, which comes with Anthropic's CLAUDE.md Management plugin, say to keep this out of CLAUDE.md. They call it a one-off fix and mark this entry as bad:

```markdown
We fixed a bug in commit abc123 where the login button didn't work.
```

Their reason is short: "Won't recur; clutters the file." A future Claude session gains nothing from a note about a problem that will not come back. The guidelines treat gotchas differently, recommending them because they prevent repeated debugging sessions. Sofia's button repair was a single event, so she leaves CLAUDE.md unchanged.